The demand-draft skill in the claude-for-legal litigation-legal plugin distinguishes echoing from repeating. Where a matter has prior correspondence, it tells Claude to echo the key terms: the same characterization of the breach, the same framing of the core obligation and the same name for the transaction. Whole sentences are not to be lifted. A letter that reads like a copy-paste signals that nothing has changed, so the new one should advance the posture with new facts, a new deadline or a new consequence.